**Worked example: how oncall-kit labels what is not yet settled**

Consider a hypothetical team running the oncall-setup skill from Anthropic's oncall-kit repository. The skill has Claude keep its drafts and guesses visibly separate from human decisions.

In Phase 1 (Mine), the alert-coverage report turns up one case of each signature. An incident that a human noticed with no alert is a coverage gap, so Claude proposes a new rule. An alert that fired long after observable onset is late, so Claude proposes a tighter threshold or window with the onset evidence. A rule that fired repeatedly with no incident is noise, so Claude proposes retiring it or raising its threshold. Every item shows provenance, and nothing is installed in this phase.

At the Phase 1 gate, after the header of self-checks, Claude posts the draft files and a summary table running from class to incident count to confidence. The reviewer corrects, deletes or confirms each failure class. A low-confidence row in a confirmed class keeps its mark until repeated confirmation in production removes it.

Phase 2 (Interview) covers policy that history cannot supply. Claude asks only eight blocks, one at a time: paging criteria, severity norms, escalation owners, deploy windows, escalation timeout and fallback alerting, alert-rule format and install mode, the read-only guarantee, and lifecycle windows and standing reports. Handoff cadence and status-on-demand signals are examples of template fields that no block covers. When writing `ONCALL.md` from `templates/ONCALL.md`, Claude fills each with a default, marks it `(proposed)` and lists it at the gate, leaving no blanks and passing off no default as the user's decision. The phase ends when the human signs off the posted `ONCALL.md` diff.